**Your own CA: rerunning setup, tool by tool**

Your own certificate authority (CA) changes how setup is rerun on a Claude Enterprise MCP tunnel:

- **Helm:** apply the change with `--set setup.force=true` after `-f values.yaml`. A failed first install or failed upgrade has its own fix.
- **Argo CD:** set `setup.skip: false`, start a full sync, then set `setup.skip` back to `true`.
- **Docker Compose:** no token is needed. On the first host, run the command below, unless you got a new setup token.

```bash
docker compose run --rm -T setup
```

Research preview tunnels require release 3.0.0 or later.